**Q: I just connected ICD-10 Codes to Claude. What can it actually do? A quick rundown, please.**

Claude's ICD-10 connector comes with six tools for ICD-10-CM diagnosis codes and ICD-10-PCS procedure codes:

- `search_codes` finds codes by description, exact code or prefix.
- `lookup_code` returns the full details of a code you already know.
- `validate_code` confirms that a code exists and is valid for HIPAA-covered transactions.
- `get_hierarchy` returns the whole code family under a category prefix.
- `get_by_category` browses diagnosis codes by chapter or 3-character category.
- `get_by_body_system` retrieves procedure codes for an anatomical system.

You can ask in ordinary language, for instance "Find procedure codes for coronary artery bypass graft by searching code prefix '021'."